**Q: Why would anyone bother connecting a second identity provider to Claude?**

Three situations call for it. The first is testing: a fictional company, Northwind Traders, could connect Okta Preview for northwind-sandbox.com so admins can try changes without touching sign-in for northwind.com. The second is an acquisition, where Contoso Partners keeps signing in through Microsoft Entra on contoso-partners.com while northwind.com uses Okta. The third is a staged migration: connect the new identity provider alongside the old one, move each domain when it's ready, then delete the old one. An identity provider here is one SSO application, and connecting more than one is a beta feature for Claude parent organizations enrolled in centralized management, on Enterprise plans and Claude Platform.